A freelance translator bought his paid Claude plan inside an app on his phone. Later he wondered whether Anthropic had written down anywhere how paying for and managing a plan purchased that way works, and he started collecting guesses from forum threads.

Forum guesses are unnecessary, because Anthropic addressed this case in its Consumer Terms of Service. The update that took effect on May 1, 2024 added clarity about how a person can pay for and manage a subscription to Anthropic's consumer services, such as Claude Pro, when that subscription was purchased via an app. The condition matters: the clarification concerned subscriptions bought through an app, which is his situation. To get the actual wording, he should open the updated Consumer Terms of Service and read them in full, as Anthropic encourages, looking for the parts on payment and subscription management.